The service wrapper is a required piece of any Claude-based ticket routing integration. A routing script uses Claude to classify the intent of a customer support ticket, and that script must be wrapped in a service before it joins the wider support workflow. The requirement covers both integration styles. It applies to the push-based approach, where the support ticket system sends webhook events that trigger your code, and it applies equally to the pull-based approach, where your code retrieves the latest tickets on a schedule.